MCP Servers and tool use are often taken to be the same thing, which is a common misconception. The two are complementary but different concepts. An MCP Server, part of the Model Context Protocol (MCP), provides pre-built tool schemas and functions. Tool use is about how Claude actually calls those tools. One concerns the supply of tool implementations, and the other concerns calling them.